# Worked example: Claude Code, tmux and iTerm2

Priya installs a Claude Code mod, written by a colleague, that draws a diagram with the `Image` element. She runs Claude Code in tmux inside iTerm2 and sees a dimmed caption, the element's `alt` text, where the diagram should be.

She starts with the baseline for any tmux session. Pictures need Claude Code v2.1.310 or later, tmux 3.3 or later, and a host terminal that is kitty 0.28 or later, Ghostty, or iTerm2 3.5 or later. Her versions pass. Claude Code is in a tmux pane and not a popup, it isn't a background session, and `focus-events` and `allow-passthrough` are both `on`.

Next come the rules specific to iTerm2. She had launched tmux with `-CC`, which blocks the picture, so she starts it again without that flag. She turns on fullscreen rendering by entering `/tui fullscreen` at the Claude Code prompt and confirms that `CLAUDE_CODE_ALT_SCREEN_FULL_REPAINT` is unset.

The caption remains, so she tests the window size from inside that tmux window:

```bash
tmux display-message -p '#{window_bigger}'
```

It prints `1`. The tmux window may be no bigger than the iTerm2 window, so she makes it fit and restarts Claude Code.

One requirement is left, and it belongs to the mod. Inside tmux the picture has to be passed as `png` or `rgba` bytes. Priya asks her colleague, who finds that the mod supplies a `file` path. After the mod switches to base64 data in `source.png`, the diagram draws.